`traces/<id>_rep<k>.json` under `baseline/` is the full transcript of one rep (repeat run) of one eval case, in the default directory for hill-climbing a Claude-powered app against a fixed eval. A file is written for every rep of every case, although the analyzer that proposes changes is handed only the train ones. Beside the traces sit `results.jsonl`, with one JSON object per case and rep, and `summary.json`, the per-variant header.

```
baseline/
  results.jsonl
  summary.json
  traces/
    <id>_rep<k>.json
```